**Iteration limits for tool loops in MCP Sampling**

Iteration limits bound the tool loops that arise in Model Context Protocol (MCP) Sampling, where a server requests LLM completions through a client. A server can supply a `tools` array so that the model calls tools, receives results and continues the conversation. When tools are used this way, both the client and the server SHOULD implement iteration limits for the loop. Sampling is deprecated as of protocol version `2026-07-28`, and new implementations SHOULD NOT adopt it.